A wedding-planning company tidies up after every event. One leftover is a small Slack group chat between a planner, a florist and a caterer, where Claude was used. The cleanup tool tries to edit its settings, then to remove it, and both calls fail.

The chat is a group direct message, and the Claude Tag API (beta, for Claude Enterprise organizations only) blocks most changes to one. These requests return `400`:

* An update that sends settings
* Attaching a Claude Tag Bundle
* Removing it from Claude Tag

The removal `400` has no `error_code`, and it occurs in every organization, whether Claude is on or off. The right response is to skip the item. One change is allowed: if a person attached a Bundle to the chat, the API can detach it. The tool can detach those Bundles and leave the record in place.